An account manager at a design studio wants to send a Claude conversation to a client, and a colleague wants to post one for the whole company. Their administrator, Jonah, needs to know which kinds of sharing are in force. The Compliance API endpoint `GET /v1/compliance/organizations/{organization_id}/settings` reports this through four booleans:

- `claude_ai_chat_sharing_enabled` ("Share chats"): members can share chats.
- `claude_ai_chat_org_sharing_enabled` ("Share chats with everyone in your organization"): members can share a chat with everyone in the organization, unless another restriction prevents it.
- `claude_ai_chat_external_sharing_enabled`: members can share chats with people outside the organization.
- `claude_ai_integration_sharing_enabled` ("Share chats that use connectors"): members can share chats that use connectors.

The client case maps to the external setting and the company-wide post to the org setting. If either chat used a connector, Jonah also reads the fourth value. Role-based limits on a member do not appear here.